**I care mostly about deals and forecasts. From what I can tell, `/market-trends` in Anthropic's research-agent demo includes venture funding and analyst views. True?**

True. The last two parts of the Trend Analysis Framework in the `/market-trends` slash command address exactly these subjects. Investment and Funding, the sixth part, examines where money is flowing, VC (venture capital) trends, and M&A (mergers and acquisitions) activity. Expert Predictions, the seventh, gathers analyst forecasts, the opinions of industry leaders, and conference themes. The command is one of the slash commands in the research-agent demo, a multi-agent research system in the GitHub repository anthropics/claude-agent-sdk-demos, and it applies these parts to whichever industry or domain you give it.